**Q: Skeleton for an MCP prompt that takes an argument? Python.**

Here is a Model Context Protocol (MCP) prompt, meaning a pre-written instruction template that a server offers to clients, with one argument:

```python
from mcp.server.fastmcp.prompts import base

@mcp.prompt(
    name="format",
    description="Rewrites the contents of the document in Markdown format."
)
def format_document(
    doc_id: str = Field(description="Id of the document to format")
) -> list[base.Message]:
    # Return a list of messages
```

The decorator gives the prompt its `name` and `description`. The argument, `doc_id` here, is a typed function parameter described with `Field(description=...)`, and you describe any other arguments the same way. The return annotation is `list[base.Message]`, so replace the comment with code that builds and returns the list of messages for Claude.